In Claude Managed Agents (beta), an `exhausted` error is a `session.error` event whose `retry_status` has the type `exhausted`. On the primary thread of a session with async tools, your next message ends scripts at just one kind of stop: an `exhausted` error from outside a model request that has no stop rule of its own. This same stop is not tied to the middle of a turn. It can also come while the server starts to run any thread again, and that moment can fall right after your answer or your message.